A useful test for a task is whether you would ordinarily do it yourself or ordinarily ask about it. Work of the first kind is where delegating to Claude pays off most. Newcomers from Chat tend to fall into asking, reading the reply, following up and repeating; the loop still functions, but it isn't how you get the most from Claude Cowork in the Claude desktop app.